# Choosing what to do after your Claude Code organization sign-in ends

Claude Code stops starting once your sign-in to an Enterprise Admin Console organization has ended. There are three ways forward, and they leave your computer in different states.

| Your goal | What to do | Do the console settings apply afterward? |
|---|---|---|
| Keep working for the organization | Run `claude auth login` and select the organization | Yes |
| Work under your own account | Run `claude auth login` and select your own account | No |
| Leave no account signed in | Run `claude auth logout` | No |

**Renew the organization sign-in** if you still need the organization's provider or gateway. VS Code users can click **Sign in again** in the chat tab and pick the organization there. When VS Code doesn't offer **Sign in again**, the terminal command does the job. The end of the sign-in also removes a gateway, Amazon Bedrock proxy, or in-app cloud sign-in, so you may have to redo that one as well.

**Switch to your own account** only where the computer's managed settings allow that account. The login command is the same one, and only your selection differs. From then on, Claude Code on that computer runs without the organization's console settings.

**Sign out** after considering what it removes. `claude auth logout` isn't limited to the organization account. It signs you out of every account, clears your saved MCP server logins and plugin secrets, and deletes the stored copy of the organization's settings. If your aim is to continue with the organization, renewing avoids that loss.

On a computer whose managed settings set `enforceAnthropicSignIn`, a session on a cloud provider or gateway starts only while you're signed in to the organization. There, the refusal message lists renewal alone.